At a travel-itinerary startup, one developer wants the agent to read only a handful of rail operators' sites, and another wants it to read everything except a few coupon sites. They try to merge both lists into the server's configuration.

A self-hosted Claude Managed Agents server takes one approach or the other, not both. `web_tools.allowed_domains` (`CMA_WEB_TOOLS__ALLOWED_DOMAINS`) names the only domains that agents can read through the web tools, `web_search` and `web_fetch`. Each of its entries covers subdomains, so `example.com` also admits `timetable.example.com`. `web_tools.blocked_domains` (`CMA_WEB_TOOLS__BLOCKED_DOMAINS`) names domains that no agent can read through those tools. Neither has a default.

The allowed list already shuts out the coupon sites, since they aren't on it, so the first developer's list covers both wishes if the narrow reach is acceptable. Setting either list also changes the default of `web_tools.enabled` from `false` to `true`.